**`available_on_other_model` (beta Claude Messages API)**

`available_on_other_model` is a `type` value of `stop_details.resumption` on a refusal returned by the beta Claude Messages API (POST `/v1/messages`). It means the refusal comes with an opaque `token` that lets a different model take over the turn. To redeem it, send the request again with `model` set to a permitted fallback target of the model that refused, leave out `fallbacks`, and pass the token in `resumption`:

```json
"resumption": {"type": "enabled", "token": "..."}
```

The token expires 5 minutes after the refusal. If the original request did not enable `resumption`, the refusal's `resumption` field is `null`.